**Q: Using `thread` in the Claude API. What parts of the thinking config can still vary from one request to the next?**

Two parts: `display` and `block_binding`. Everything else in `thinking`, such as the `type` or `budget_tokens`, is fixed for a message thread, so choose it before you start.

For example, you might begin a thread with `{"type": "adaptive", "display": "omitted"}` and later send `{"type": "adaptive", "display": "summarized"}` to read reasoning summaries while debugging. Moving from `"adaptive"` to another type within that thread isn't possible.

`block_binding` belongs to preserved thinking and requires the `thinking-binding-controls-2026-08-01` beta.